**Marking which part of an example is input and which is output**

An example in a Claude prompt has two parts, the sample input and the response wanted for it, and Claude should be able to tell which is which. The way to mark them is to wrap each part in XML tags, a practice to follow every time examples are included. Tags such as `<sample_input>` and `<ideal_output>` do this job:

```xml
<sample_input>
Oh yeah, I really needed a flight delay tonight! Excellent!
</sample_input>
<ideal_output>
Negative
</ideal_output>
```